**How do I keep my own network policy limiting port 8400 once the egress gateway is on? Self-hosted Claude Managed Agents, Kubernetes.**

Set this in `cma-server-values.yaml` when you turn on the server's side of the gateway (`cma-egress`):

```yaml
egressGateway:
  ownAPIPortPolicy: true
```

Without it, the chart's policy admits every source on 8400, the API port. With it, your policies must allow these sources there:

* Your clients or load balancer
* Sandboxes and the dispatcher in the `cma` namespace
* Pods with the label `anthropic.com/role: environment` in the `cma-server` namespace

Metrics access moves to you as well. Allow any Prometheus scraper on port 9464 in your own policies, and don't set `server.telemetry.prometheus.scraper.namespace`.